**`brew install`, `git clone`, and `npm config set` in plugins**

`brew install` and `git clone` are examples of commands that fetch code, and `npm config set` is an example of one that changes a package manager's settings. The Claude plugin directory's scan flags both kinds in a plugin's hooks, skill `` !`…` `` lines, and scripts, and the fix for both is removal. In place of a fetch, ship the code inside the plugin or ask people in the README to install it. With Verified status, a new plugin or an update that adds such a command is refused.